**I'm new to this, so bear with me. I've paged through Zoom REST results using `next_page_token`, and now I'm trying GraphQL and it talks about a cursor. Is there a trap here that I should know about?**

There is, and other developers have fallen into it. The Zoom plugin for Claude, in the anthropics/knowledge-work-plugins repository, keeps a short list of GraphQL pitfalls seen in forum threads. One entry is confusing GraphQL "cursor" pagination with the REST `next_page_token`. Pagination means fetching a long result in successive pieces. The `next_page_token` belongs to Zoom's REST side, while cursor pagination belongs to GraphQL, so keep the two separate and don't assume your REST paging logic carries over unchanged.